**Running the default Haiku model uncached in Claude Code**

To stop Claude Code from caching prompts for the model behind the `haiku` alias, one environment variable handles every place that model is used. If the default Haiku model is also your main model, the main conversation loses caching as well, provided you are on Claude Code v2.1.283 or later. The variable is `DISABLE_PROMPT_CACHING_HAIKU`, and it takes effect with the value `1`:

```bash
DISABLE_PROMPT_CACHING_HAIKU=1 claude
```